When an output from Anthropic's Claude for Law School Clinics plugin used a default that ought to be tuned, the skill that produced it says so. The user can respond by telling a skill to record a new position, by running setup again, or by opening and editing one file by hand:

```
~/.claude/plugins/config/claude-for-legal/legal-clinic/CLAUDE.md
```

That file is the practice profile of the `legal-clinic` plugin in the claude-for-legal repository, and this feedback is how it gets better with use.